Base44's workflow, as described in Anthropic's July 2026 customer story, had Claude Fable 5 executing complex tasks while the team of Yoav Orlev, Head of Product, reviewed, tested, and approved the code before shipping it. Before that model, this type of work at the vibe-coding company had to wait for its top three engineers or a specialist to become available.